**When does a newly defined tool become callable?**

Availability begins at the system message that holds the definition and continues through the later conversation. Take a Claude Messages API request to `claude-opus-5-6` that sends the `inline-tools-2026-09-15` beta header, keeps `get_weather` in `tools`, and defines `db_query` by value right after the first user turn. The response to that very request can call `db_query`. A Python SDK loop written for declared tools picks the call up:

```python
for block in response.content:
    if block.type == "tool_use":
        print(block.name, block.input)
```

It prints `db_query` and an input containing `sql`, because the call arrives as an ordinary `tool_use` block.